A two-person travel startup already runs its booking site on Amazon's cloud, and its founder wants to add a language model without leaving that environment. She has heard that Anthropic's model was integrated with an Amazon service in April 2023 and wonders whether an account like hers can use it.

Anthropic answered that question on September 28, 2023, when it announced that Claude was generally available on Amazon Bedrock, the fully managed service that gives Amazon Web Services (AWS) customers secure cloud access to foundation models. General availability meant, in Anthropic's words, that "every AWS customer can now build with Claude." The founder's company is an AWS customer, so from that date she could start building with Claude on Amazon Bedrock. For those already set up there, Anthropic pointed to its documentation page for developer resources and prompt engineering guidance.